The infrastructure README of anthropics/riv2025-long-horizon-coding-agent-demo, an archived demo repository, lists what follows once the API key is set. The Docker image is built from the project root, tagged with the `EcrRepositoryUri` stack output, and pushed after an ECR login. A forced new deployment then makes the ECS service use the image.

```bash
docker build -t claude-code-agent:latest .
ECR_URI=<EcrRepositoryUri>
docker tag claude-code-agent:latest $ECR_URI:latest
aws ecr get-login-password --region us-east-1 | \
  docker login --username AWS --password-stdin $ECR_URI
docker push $ECR_URI:latest
aws ecs update-service \
  --cluster <EcsClusterName> \
  --service <EcsServiceName> \
  --force-new-deployment
```